**Dialogue: "Weren't We Already Approved?"**

Priya, an engineering manager, stops by the desk of Tomas, who administers the company's Claude API organization.

**Priya:** Our support tool's vendor sent a link and asked us to apply to Anthropic. What is it for?

**Tomas:** It's the route for companies that use Claude inside a vendor's product and were asked by that vendor to apply for zero data retention or Enterprise Frontier Safeguards. That's EFS, and it's in beta. If no vendor had asked, the regular "Apply for Enterprise Frontier Safeguards" process would be the one to use.

**Priya:** Anthropic approved our company already. Do we fill in everything again?

**Tomas:** No. An approved company links its organization in the Verification Portal, Anthropic's application site, then skips the application and moves to finishing setup.

**Priya:** Suppose we hadn't been approved. Could I have applied from my individual account?

**Tomas:** Individual accounts can't apply. The applicant needs the Organization Admin role in the company's organization on the Claude API, and the same role in each organization already linked to it in the portal. The sign-in has to use a work email address on the company's domain.

**Priya:** And what can approval give the requests we send through this vendor?

**Tomas:** Up to two things. One is a data retention exemption, which depends on the vendor having Legacy zero data retention and finishing its own steps with Anthropic. The other is EFS, provided the vendor supports it.

**Priya:** Does that stretch to things we sell to customers?

**Tomas:** Through the vendor, approval covers internal use only. The application makes the company confirm that.